The GitLab access token for a GitLab-synced plugin marketplace (beta, on Claude Team and Enterprise plans) is what Claude uses to read the marketplace project and any plugin source projects on the same host. It can be a personal, group, or project access token, and its user needs the Reporter role or higher on those projects. A legacy (scoped) token requires at least the `read_api` scope. A fine-grained personal access token requires three permissions: Project: Read, Branch: Read, and Repository: Read.